Searching documentation and reading it in full are handled by separate tools in one Claude marketplace entry. Reading falls to two full-docs tools, ReadFullDocsArticle and ReadFullDocsMethodSchema. Searching is split across five: SearchWixWDSDocumentation, SearchWixRESTDocumentation, SearchWixSDKDocumentation, SearchBuildAppsDocumentation and SearchWixHeadlessDocumentation. The entry that lists this pair and this group of five is the Wix connector for Claude.